An agent built with Managed Agents gets quicker output when its model object carries a speed setting, whereas a direct Messages API call gets quicker output when that setting sits on the request. The value is identical in both products, `speed: "fast"`, and only the placement differs. Either way, the feature being switched on is fast mode, which gives supported Claude models up to 2.5x the output tokens per second at premium pricing.